# Timeline: How the MCP Governance Working Group Charter Took Shape

The Governance Working Group (WG) of the Model Context Protocol (MCP) keeps a Changelog in its charter. Four dated entries from 2026 describe the document's history.

**2026-05-06.** The initial charter was dated on this day.

**2026-10-08.** The charter was aligned with the WG/IG model from 2026-09. WG/IG stands for Working Groups and Interest Groups, the group types used in the MCP community.

**2026-10-11.** Core Maintainers approved the charter, three days after the alignment.

**2026-12-17.** An update matched the charter's change routes and pull request (PR) access to current policy.

## Why the approval entry matters

Of these four dates, the approval date is the one that starts the clock. The group's success criteria have two horizons, six months and twelve months, and both run from the charter approval date recorded in the Changelog. They do not run from the initial draft of 2026-05-06 or from the later update of 2026-12-17. The interim Lead's term, which lasts no more than one year, is measured from the same approval date.

The calendar labels attached to the horizons need care. The charter gives 2027 Q2 for the six-month criteria and 2027 Q4 for the twelve-month criteria, and it says that these dates assume approval in November 2026. The approval that the Changelog records took place on 2026-10-11.